Every time the contracts team needs Claude to see a playbook, Omar, the office's IT administrator, watches someone download it from the shared drive and upload it again by hand. The templates and term lists get the same treatment.

Connecting document storage lets Claude reach those files directly. With the Google Drive integration enabled, Claude can pull playbooks, templates and term lists straight from shared drives. A team that keeps its documents elsewhere can connect Microsoft 365, Notion and Box accounts, or use other connectors to reach its documentation.

These connections are optional when preparing a legal review Project in Claude. Adding the documents as uploads also gives Claude the context it needs, so Omar can choose whichever route matches where the firm's files live.